**I hit a weird bug in Claude Code and typed `/bug` to report it, but it got refused. I assumed bug reports would always go through, since they're just feedback. Our org has Zero Data Retention, if that matters.**

It does matter. Submitting feedback from Claude Code sends conversation data to Anthropic, so feedback submission is disabled for organizations on Claude for Enterprise that have Zero Data Retention (ZDR) enabled. Three commands are affected: `/feedback`, `/bug` and `/share`. Trying one of the others in place of `/bug` won't help, because the block covers all three and is enforced in the backend, independent of what your terminal shows.